Priya manages endpoints for a game studio and has been asked to stop the Claude desktop app from reporting crashes to Anthropic. She wonders whether one setting is enough and what else it switches off.

In Claude Desktop on third-party (3P), the managed-configuration key is `disableEssentialTelemetry`. Once it is `true`, neither the app nor Claude Code sends Anthropic crash or error reports. The same key also halts product analytics and Claude Code's usage telemetry.

Two exceptions matter. On versions before Claude Desktop 20.24353.0, product analytics and Claude Code's usage telemetry stop only when `disableNonessentialTelemetry` is `true` as well. And where the Claude API is the provider, the usage metrics that feed the organization's own reports keep going until `disableNonessentialTelemetry` is also `true`. If Priya has older installs or uses the Claude API and wants those stopped too, she sets both keys.